The call-types guide (`call-types-guide.md`) is a reference file of the call-prep skill in the partner-built Common Room plugin, which is published in Anthropic's knowledge-work-plugins GitHub repository. It covers six kinds of sales call: Discovery, Demo, Expansion, Renewal/Retention, QBR (Quarterly Business Review) and Save/Risk. Each call type gets a stated goal followed by a short list of preparation steps. The file's path is `partner-built/common-room/skills/call-prep/references/call-types-guide.md`.